The optional top-level fields of an MCPB v0.4 manifest mostly describe the bundle, a local stdio MCP server packaged with its runtime. `display_name` is a human-friendly name that falls back to `name`, and `long_description` is Markdown shown on the detail page. `icon` or `icons` gives paths to icon files in the bundle, and `screenshots` is an array of image paths. `homepage`, `repository`, `documentation`, `support` and `privacy_policies` hold URLs. `license` is an SPDX identifier, `keywords` is a string array for search, and `localization` holds i18n bundles. `user_config` (install-time settings) and `compatibility` (host, platform and runtime requirements) are optional too.